When Claude taps an iOS Simulator element in Claude Desktop by matching its text, Claude Code's telemetry omits the text but notes which property was matched against it, either `"value"`, `"role"` or the default `"label"`. For `rotate`, `press_key`, `set_keyboard` and `set_appearance` calls, the same field instead records the chosen option, so a left rotation shows `"left"` and the return key shows `"return"`. That field is `sdk_host.action_state` on the OpenTelemetry event `claude_code.host.mobile_simulator.action`, which requires Claude Code v2.1.213 or later.